**Snowflake on the Claude Marketplace: An Overview**

Snowflake appears on the Claude Marketplace under the label "AI Data Cloud" and is marked as powered by Claude. Its listing describes a data and AI platform with three groups of users: developers, analysts and business teams. These groups use it to build AI applications, automate workflows and answer questions from data. The listing's tagline reads, "Put accurate, governed AI to work on your enterprise data."

Claude's role, according to the listing, is to power three Snowflake products: Snowflake CoCo, Snowflake CoWork and Cortex Agents. Together they are meant to give every role AI tools purpose-built for governed enterprise data. The listing ties this to location. Everything runs in Snowflake, the place where a customer's data, context and security policies already live.

Of the platform's three uses, answering questions from data corresponds most directly to Snowflake CoWork, the tool for natural language analytics. Natural language analytics here means that a person asks a business question in plain English and receives an answer drawn from the organization's governed data. The listing calls these answers accurate and states that every CoWork response is grounded in Snowflake's semantic layer. Both statements are claims that the listing makes about the product.